Tidying its routes, a pet-boarding marketplace renames `/hooks` to `/integrations/agent-events`. The usual team habit is to leave a permanent redirect on the old path so that callers find the new one.

That habit breaks Claude Managed Agents webhooks (beta). Anthropic never follows redirects, and a `3xx` disables the endpoint on the first attempt. The supported way to move a receiver has these steps:

1. On the Claude Console's Webhooks page, add a new endpoint with the new URL.
2. Subscribe it to the same event types as the old one.
3. Update `ANTHROPIC_WEBHOOK_SIGNING_KEY`, because the new endpoint has its own `whsec_` signing secret, shown only once at creation.
4. Delete the old endpoint.

Skipping the third step leaves the marketplace's handler checking new deliveries against the old endpoint's secret.